Adspirer Ads & Performance Marketing Agent, a plugin on the Claude marketplace, includes competitor ads research among the features in its listing. It pulls any brand's live ads from the public ad libraries. The user can then see which ad creative and which angles that brand is running.